**Q: We're wiring log alerts for the Cookbook's `scheduled_review.py`. What does a healthy run look like, and what should page someone?**

A completed run of this Python Claude Agent SDK reviewer exits 0 and prints a verdict, `VERDICT: ok` or `VERDICT: concerns`, plus a completion line, `REVIEW-RUN-COMPLETE: cold` or `REVIEW-RUN-COMPLETE: resumed`. Failed runs never print a verdict.

Alert on these:

- `VERDICT: concerns`, even though the exit code is 0.
- Any `REVIEW-RUN-EXIT` code other than 99. The crontab entry writes this marker for non-zero exits, and 99 is just a skipped overlapping run.
- A cycle whose completion line is missing with no 99 skip to explain it.

Anchor every grep at the start of the line. Finding text is clipped onto single indented lines, so a real marker only ever begins its own line.